**Am I right that slow audits were holding up Charm Industrial's revenue before it started using Claude?**

Yes. Charm Industrial sells verified carbon removal credits, and under its traditional approach to managing data, carbon audits took three to six months. Anthropic's case study on the company spells out the consequence: work completed in January would not generate revenue until mid-year. Delayed revenue was one of two problems. Because data was collected and processed manually, there was also a greater risk of delays in identifying errors, and that made corrections difficult and costly.